**Q: Which part of Anthropic's Meeting Prep Agent actually creates the briefing file, and where does it end up?**

That job belongs to `pack-writer`, the tier that the Meeting Prep Agent managed-agent template in anthropics/financial-services marks as the Write-holder, meaning it is the tier with the `Write` tool. Its tools are `Read`, `Write` and `Edit`, and it has no connectors. The file it produces is a `.pptx` deck at this path:

```
./out/briefing-<client>.pptx
```

Although it writes the pack, `pack-writer` never opens client-provided content directly. The template treats client-provided documents and inbound emails as untrusted, and only the `news-reader` tier touches them, using just `Read` and `Grep`.